Reviewing a launch script, Samir sees a line that throws away his API credentials before anything starts. It looks like a mistake, and he drafts a change to delete it.

The line is intentional. It appears in the self-hosted sandbox demos of anthropics/claude-quickstarts, in the `start.sh` of all four poller demos (`docker/`, `docker-memory/`, `archil/` and `openshell/`) and in `openshell-policy/start.sh`:

```
unset ANTHROPIC_API_KEY ANTHROPIC_AUTH_TOKEN
```

In these demos a self-hosted Managed Agents environment is a work queue, and a host process polls it with the environment key. The sandbox host runs on that key alone, so the scripts deliberately clear the other two variables. The runbook's instruction is direct: "Don't "fix" that." Samir leaves the line in place. If `start.sh` says `set ANTHROPIC_ENVIRONMENT_KEY`, the missing piece is the environment key, which belongs uncommented in `.env` or exported in that shell.